When you store a Claude Enterprise MCP tunnel's connect token yourself on a Helm install, replacing a leaked token means moving to a fresh Kubernetes Secret. Write down the old Secret's name first, because you delete that Secret at the end. Put the new token in a new Secret, point your values at it, apply the change, and confirm that the pods read only the new one before the deletion. The value that you read at the start and change along the way is `tunnel.connectTokenSecret`.